# Pull request: IAM policy for the support chat role on Claude Platform on AWS

**Context.** The chat backend signs requests with SigV4 and calls Claude Platform on AWS, the Anthropic-operated Claude API. It answers users live and has no use for batches. This change adds a custom policy with four statements.

| # | Effect | Actions | Resource |
| --- | --- | --- | --- |
| 1 | Allow | `CreateInference`, `CountTokens`, `GetModel`, `ListModels`, `GetWorkspace` | `arn:aws:aws-external-anthropic:*:*:workspace/*` |
| 2 | Allow | `ListWorkspaces`, `sts:TagGetWebIdentityToken` | `*` |
| 3 | Allow | `sts:GetWebIdentityToken` | `*`, with conditions |
| 4 | Deny | `CreateBatchInference`, `GetBatchInference`, `ListBatchInferences` | `*` |

Actions shown without a prefix take `aws-external-anthropic:` in the JSON, as in `aws-external-anthropic:CreateInference`.

**Statements 1 to 3** permit real-time inference for a SigV4 caller, including the two AWS STS actions that every caller needs.

**Conditions on statement 3.** A `StringEquals` test requires `aws:CalledViaLast` to be `aws-external-anthropic.amazonaws.com`, so the grant applies only when the platform's gateway makes the call. A `ForAnyValue:StringEquals` test requires `sts:IdentityTokenAudience` to match `https://api.anthropic.com` or `https://platform.claude.com`. This mirrors how the `AnthropicFullAccess`, `AnthropicLimitedAccess` and `AnthropicReadOnlyAccess` managed policies restrict the action.

**Reviewer question: is a separate deny needed for downloading batch results?** No. `GetBatchInference` is the action behind both the batch results route and the batch metadata route, so statement 4 closes both reads.

**Out of scope.** The policy assumes SigV4. A move to API key authentication would need `aws-external-anthropic:CallWithBearerToken` added to statement 2.